**Why a mod's title bar blue looks pale, and how it is set**

A Claude Code mod's blue shows up as only a faint tint on a session window's title bar in Claude Desktop (v19.28495.1 or newer; v19.56994.1 or newer on a third-party provider). That is expected, since the app applies just a small amount of the color. To see it, start a new local session in the Code tab and open it in its own window. The blue comes from two `Object.assign` calls placed directly below `const { theme } = makeColors(...)` in the mod's `register.js`:

```javascript
Object.assign(theme.inputs.light, { 'bg-title-bar': '#1d5fd1' })
Object.assign(theme.inputs.dark, { 'bg-title-bar': '#7fb0ff' })
```